Marta runs IT for a small robotics firm that uses GitLab. She removed the GitLab host from the list of hosts that the agent may reach, expecting merge request status to vanish from Code sessions. It still shows up.

In Claude Desktop on third-party (3P), the app itself reads the status of a Code session's pull requests, GitLab merge requests, and Gerrit changes. The egress allowlist, `allowedEgressHosts`, doesn't limit the reads from GitHub and GitLab. Those use the user's own sign-ins for the `gh` and `glab` command-line tools.

To stop the GitLab reads, Marta sets `disableNonessentialServices` to `true`. The same setting stops the Gerrit reads, so anyone at the firm who follows Gerrit changes in Code loses that status too. The allowlist does matter for Gerrit: a change on a `googlesource.com` host is read only if the list allows `<name>-review.googlesource.com`.